A freelancer named Tobias has two jobs to pass to developers this week. The museum ticketing page lives in Figma, while the bakery's order form exists only as a screenshot and a paragraph of notes. He wonders whether Claude can write engineering specs for both.

It can, through the `design-handoff` skill in the design plugin of Anthropic's anthropics/knowledge-work-plugins repository on GitHub. The skill is invoked as a slash command:

```
/design-handoff $ARGUMENTS
```

The argument is a Figma URL or a design description. When a Figma URL is provided, the skill tells Claude to pull the design from Figma, so Tobias gives the link for the museum page. Without a URL, Claude works from the description or screenshot provided, which covers the bakery form.